**Q: My listener in the email-agent demo (claude-agent-sdk-demos) calls `context.notify()` and nothing shows up. No error either. Why?**

Check how you constructed `ListenersManager`, the TypeScript class that loads and runs listener scripts. Its constructor takes two arguments: an injected EmailAPI instance and an optional notification callback. The `notify` method only acts when that callback exists. If you left it out, `context.notify()` does nothing and throws no error.

Pass a function as the second argument:

```typescript
this.listenersManager = new ListenersManager(
  this.emailApi,
  (notification) => this.broadcastNotification(notification)
);
```

In the demo's `EmailSyncService` class, `broadcastNotification` sends each notification as JSON to all connected WebSocket clients. The first argument, the EmailAPI instance, is what carries out email actions such as archiving and starring.